**Early Claude Tag tasks that are easy to grade**

Someone new to Claude Tag, Claude in Slack, benefits from results they can check quickly. A summary of days they witnessed is one such result, since they already know what happened; `@Claude catch me up on this channel since Monday.` requests it and limits the time range. A short list is another: `@Claude learn what you can about my role from this workspace, then tell me three tasks you could take off my plate this week.` caps the output at three items, giving a personalized starting point and a menu to draw later tasks from.